# Worked Example: A Four-Command Deployment in Claude Code

The "Complete Deployment Workflow" example appears in advanced-workflows.md, a reference of the command-development skill in the plugin-dev plugin (anthropics/claude-plugins-official). Four slash commands share one state file, `.claude/deployment-state.local.md`, and each of the first three ends by naming the command to run next.

**Step 1: initialize.** The first command declares `argument-hint: [environment]` and `allowed-tools: Write, Bash(git:*)` in its frontmatter. It writes the YAML below, where `$1` is the first positional argument and the !` syntax executes Bash:

```yaml
---
workflow: deployment
environment: $1
branch: !`git branch --show-current`
commit: !`git rev-parse HEAD`
stage: initialized
timestamp: !`date -u +%Y-%m-%dT%H:%M:%SZ`
---
```

Its last line is `Next: Run /deployment-validate`.

**Step 2: `/deployment-validate`.** With `allowed-tools: Read, Bash`, this command loads the state through an @ file reference, `@.claude/deployment-state.local.md`. The example shows the branch check, tests and build as PASS, updates the state to 'validated', and sends the user to `/deployment-execute`.

**Step 3: `/deployment-execute`.** This command has `allowed-tools: Read, Bash, Write`. It reads the same file reference, runs !`deploy.sh [environment]`, sets the state to 'completed', and points to `/deployment-cleanup`.

**Step 4: `/deployment-cleanup`.** The final command has only `allowed-tools: Bash`. It closes the workflow by deleting the shared file:

```markdown
Removing deployment state...
rm .claude/deployment-state.local.md
```

According to advanced-workflows.md, the complete workflow demonstrates state management, sequential execution, error handling and clean separation of concerns across multiple commands.